A warehouse inventory chatbot team has a launch note reading "prompt reuse confirmed" with a screenshot attached. Five engineers have edited the prompt-building code since then, and nobody has looked again.

Prompt caching on the Claude API needs verifying after every change to prompt-assembly code, because a broken cache raises no error. A standing check is better than a one-time look. One option is monitoring on the response's `usage` fields. The other is an integration test that sends the same request twice and asserts that the second one read tokens from cache.

In this Python SDK test, `send_app_request` is the team's own helper, which builds the prompt through the production code path and returns the API response:

```python
def test_second_request_hits_cache():
    send_app_request()
    response = send_app_request()
    assert response.usage.cache_read_input_tokens > 0
```

A change that makes the identical second request read nothing from cache now fails the test.